`BetaClaudeTagBundleCredentialHeaderParam` defines a header for a Claude Tag Bundle credential to send. It has two string fields:

- `name`: an HTTP header name, up to 128 bytes.
- `value`: the header's whole value, with any scheme, as in `Bearer sk_...`, up to 8,192 bytes.

The `value` is never returned. The related `BetaClaudeTagBundleCredentialHeader` object in Anthropic's beta organization API has only the header's `name`.